For a laundromat chain's machine-status bot, a developer keeps the hosted tool servers in a config file and wants a small check that catches bad entries before anything is sent to Claude. She needs the exact list of fields and their rules.

Those entries feed the `mcp_servers` array of the MCP connector, the beta Messages API feature that connects to remote Model Context Protocol (MCP) servers. A definition has four properties, all strings:

- `type` is required, and `url` is currently its only supported value.
- `url` is required and must start with `https://`.
- `name` is required and must be unique.
- `authorization_token` is optional and holds an OAuth token when the server requires one.

An entry with all four fields passes her check:

```json
{
  "type": "url",
  "url": "https://machines.example.com/sse",
  "name": "machine-status",
  "authorization_token": "YOUR_TOKEN"
}
```